Submitting a batch of Claude Messages requests through AWS calls for a host name that includes the AWS region and a header that identifies the workspace. The POST goes to this URL with these two Anthropic headers:

```
https://aws-external-anthropic.$AWS_REGION.api.aws/v1/messages/batches
anthropic-version: 2026-10-21
anthropic-workspace-id: $ANTHROPIC_AWS_WORKSPACE_ID
```

The region comes from `$AWS_REGION` and the workspace from `$ANTHROPIC_AWS_WORKSPACE_ID`. This is the Create a Message Batch endpoint as offered on Claude Platform on AWS.